How complete a member's organizational search results are in Claude depends partly on how many connectors that member has enabled: more connectors give more comprehensive results. Those connections are made on first use. A guided onboarding flow presents recommended services, and the member signs in to the ones to be searched (Slack, Google, Microsoft 365). To reach the flow, click the project labeled "Ask {org name}" in the sidebar, which is the home of enterprise search on Team and Enterprise plans after an Owner has set it up.